**The producer approved it after lunch**

A game studio's bug-triage assistant asks a producer to approve certain actions, and it also calls a slow crash-log service. The producer approves an action an hour late and sees a success message, but the action never happened. A slow log result fails with 400.

Both answers went to a thread of a workflow run, a background multi-agent job in Claude Managed Agents (beta), after the server had archived that thread. From then on, a tool result for one of its calls has no effect and can return 400. On a 400, find the call's thread in the thread list; the call event's `session_thread_id` names it. If its status is `terminated`, the result came too late and should be dropped.

Confirmations behave differently. A late one returns 200, which doesn't mean that the tool ran, so the interface shouldn't report the action as done from that response.